**"When to Use This Skill" sections and skill-creator**

"When to Use This Skill" sections in the body of a SKILL.md file are not helpful to Claude, according to the skill-creator skill in Anthropic's financial-services repository. The reason is loading order: the body, which holds the Markdown instructions, is only loaded after the skill triggers. The guide therefore says to include all "when to use" information in the `description` field of the YAML frontmatter and not in the body.